After an afternoon of experimenting, a graduate student named Farah wants her laptop back to its earlier state. She ran a local cluster to try hosting an agent, and now she wants both the cluster and the generated certificate files gone.

She had been following the Kubernetes hosting example for the Claude Agent SDK in Anthropic's claude-cookbooks repository, whose `kind-quickstart.sh` runs everything end to end on a local kind cluster. The same `kubernetes/` directory has a matching cleanup script:

```bash
./teardown.sh        # kind delete cluster + remove certs/
```

The script does two things. It deletes the kind cluster with `kind delete cluster`, and it removes the `certs/` directory, which holds the TLS files for the egress proxy (`ca.crt`, `proxy.crt` and `proxy.key`). Those files can be created again by `generate-certs.sh`, which produces a self-signed CA and a proxy certificate.